**If I re-run MCP tunnels `setup init` without giving it a tunnel ID, do I end up with a second tunnel?**

Not if the output destination already holds a tunnel ID. In MCP tunnels on Claude Platform (research preview), `setup init` reuses an ID stored in its output on re-runs. With no ID supplied and none stored, it creates a new tunnel.

To attach to a specific existing tunnel, pass its ID, which begins with `tnl_`, through the `--tunnel-id` flag. The command also reads the ID from the `TUNNEL_ID` environment variable. The flag has no default value.

Since the reuse depends on what is stored in the output, point `--output` at the same directory or Kubernetes secret when you re-run the command for the same tunnel.